Lena, a QA engineer, was hunting through folders on her computer for diagnostic files to attach to a bug report about the Claude Desktop app. She planned to paste whatever she found into a public GitHub issue.

Claude Desktop can package its logs for her. Open **Help > Troubleshooting** and select the item that starts with **Show Logs**; this saves the logs as a zip file.

The pasting step needs care. Log excerpts can include file paths and other details from the user's environment, so Lena should review them before posting to a public issue. Alongside the logs, her report should give the desktop app version, her operating system, and the exact error message. The public tracker at https://github.com/anthropics/claude-code/issues is meant for problems that also reproduce in the standalone `claude` CLI.